**Which OpenSSH versions Claude Desktop on 3P accepts**

OpenSSH 7.6 is the oldest client that an administrator can designate for SSH sessions in Claude Desktop on 3P. Windows has two further conditions: the program must be an `.exe` file, and it normally has to be Microsoft OpenSSH 9.4 or newer. A Windows device without that version connects through the app's built-in SSH library if the engine-selection key `sshTransport` is `auto` or not set. These requirements apply to the program whose absolute path is given in the managed-configuration key `sshClientPath`.